**What happens at route 101 on a Claude Enterprise MCP tunnel**

*If I go over the route cap, I figure the extra ones just get ignored and the first hundred keep working. Correct?*

That assumption would cost you an outage. A Claude Enterprise MCP tunnel supports 100 routes at most. Above 100, the tunnel stack's tunnel client can't connect, and none of its routes work, including the ones that were fine before. Count carefully, because every route is included. A route for an OAuth authorization server uses up a place just as a route for an MCP server does. For example, 98 MCP server routes plus 3 authorization server routes make 101, which is over the limit.